Version 3.9 is what the `python3` bundled with macOS provides, and it is too old for Anthropic's macOS demo of Claude computer use. The fix is to get a newer interpreter, through `brew install python@3.13` or the python.org installer for instance, and build the virtual environment with it, substituting its name if it differs:

```bash
python3.13 -m venv .venv
```

Python 3.11+ is the stated requirement of the computer-use-best-practices quickstart in anthropics/claude-quickstarts.